The claude.com guide "Zero Trust for AI Agents" describes its own aim as showing how to apply Zero Trust to agentic deployments, that is, deployments of autonomous AI agents, while addressing current threat vectors. By its account, the coverage starts with establishing secure foundational capabilities through a tiered framework and extends to running defensive operations "at the speed autonomous threats demand."